Keeping a checkout URL away from the model is a matter of timing in Claude Commerce Agents: the link is added to the checkout card's payload by the executor only after the model has made its call. The example cards in Anthropic's anthropics/commerce-agents repository will link a URL only if it uses `https`. Because payment finishes outside the conversation, the deployment should queue an app event at completion for the next turn to read. The value the executor adds is whatever `checkout_handoff` returns.